**Q: Claude Console, Legacy ZDR org. How do I switch the workspace for non-eligible customers to 30-day retention?**

For a platform offering zero data retention (ZDR) on Covered Models, it takes four steps in the Claude Console:

1. Select your "All other customers" workspace from the dropdown.
2. Select "Standard data retention (30-day retention)."
3. Click "Save."
4. Accept the terms in the confirmation dialog.

Do this before sending any Covered Model requests for customers who aren't eligible for ZDR, because new workspaces in a Legacy ZDR organization follow the organization's ZDR setting. If your organization signed a separate ZDR addendum for your customers, ask your Anthropic account team before you send traffic through a new workspace.